Getting a copy of a Claude Team plan invoice does not depend on finding the original email. On a Team plan bought directly on the web, an owner of the organization can retrieve any invoice from the account itself. The "Download invoice" button is in a new Stripe tab, and that tab opens when the owner clicks "View" beside the relevant entry. The entries are listed in the account's Invoices section.